A freelance translator splits her week between several AI assistants. One drafts glossaries, another helps with client emails, and each new chat begins with her retyping what was finished yesterday and what comes next. She wants a single thread of tasks that carries over from one conversation to the following one.

Taskaid, a plugin in the Claude marketplace, is aimed at this kind of problem. Its listing describes it as "Task management between you and your agents" and says it keeps work, context and next steps connected across conversations and assistants. That second claim matches her complaint, since her trouble is losing the thread when she switches chats or tools.

To look it up, she opens https://claude.com/marketplace/plugins/taskaid. The page names Satria Technologies Private Limited as the maker and shows the label "Anthropic verified".